A conversation with the Anthropic account team belongs ahead of one permanent step: joining the staff-use Claude organization to the customer-traffic organization so that staff can get the Enterprise Frontier Safeguards (EFS) beta. That link can't be reversed, and it may close off certain access levels. The access levels in question are those of the Cyber Verification Program, so the question matters to companies planning to apply for one.